**Review season is coming up and I have a stack of reviews to write. How does the Windmill HR connector for Claude help with that?**

It helps with both tracking and drafting. The Windmill HR connector can follow your review cycles and tell you who has finished and who still needs a nudge. The listing suggests asking Claude, "Who hasn't finished their reviews in the Q3 cycle?" When you sit down to write a review, the connector can pull the full context on that person: feedback, AI recaps (Windmill's weekly AI-generated summaries of an employee's work) and notes from 1:1 meetings. What you can see depends on your Windmill role and permissions.